You might specify a model for auto mode classifier requests in Claude Code and find that the choice has no effect, with Claude Code selecting the classifier model the way it would with nothing specified. One cause is an organization allowlist: if `availableModels` in managed or policy settings excludes that model, the value in `CLAUDE_CODE_AUTO_MODE_MODEL` is disregarded.